Code sessions in Claude Desktop began receiving administrator-configured plugin marketplaces on 2026-08-17, joining Cowork. Required plugins and automatically installed plugins from those marketplaces came along with the change. It shipped in v1.32352.0 for third-party (3P) deployments and concerned marketplaces defined through `allowedPluginMarketplaces`, a setting that was in beta.